**QuickstartClient: the C# example client for MCP**

QuickstartClient is the C# example client for the Model Context Protocol (MCP). It is a .NET console application that works as an LLM-powered chatbot: it connects to an MCP server, lists the tools that the server offers, and lets Claude use them to answer queries. Building it requires .NET 10.0 or higher and an Anthropic API key, which comes from the Claude Console. Windows, Linux and macOS are all supported operating systems.